# Questions from GitHub Enterprise Server Administrators About the Claude Code App

Claude Code connects to a self-managed GitHub Enterprise Server (GHES) instance through a GitHub App, on Team and Enterprise plans.

**How is the app created?**
The guided setup generates a GitHub App manifest, a pre-filled app configuration, and redirects the Owner to the instance to create the app in one click. A manual setup is the alternative when the environment blocks the redirect.

**Which permissions are read-only?**
The manifest limits five permissions to read access: Actions, Commit statuses, Merge queues, Metadata, and Organization members.

**Why both Actions and Commit statuses?**
Actions supplies CI status for auto-fix. Commit statuses supplies CI status from providers that report commit statuses instead of check runs.

**What are Metadata and Organization members for?**
GitHub requires Metadata for all apps. Organization members matches the Claude GitHub App on github.com, which uses it to check a connecting user's organization role when linking an installation.

**Which webhook events does a guided-setup app receive?**
Pull request and comment activity arrives through `pull_request`, `pull_request_review`, `pull_request_review_comment`, `pull_request_review_thread`, and `issue_comment`. It also subscribes to `check_run`, `check_suite`, `status`, `push`, `release`, and `merge_group`.

**What if our instance has no merge queue permission or event?**
The Merge queues permission lets the app read a queue's commits and receive `merge_group` events. If the instance doesn't offer that permission or event, use the manual setup and leave both out. Cloud sessions, Code Review, Claude Security, and plugin marketplaces keep working.